Helen Qureshi, a solo consultant who sells training workshops, installed Anthropic's sales plugin and looked through its configuration to see how her Google tools would be linked. Three entries had no web address, and she assumed the file was incomplete.

The missing addresses are documented. In the sales plugin, `.mcp.json` is the file that pre-configures MCP servers, the connectors to outside tools. Google Calendar, Gmail and Google Drive appear in it without a URL. The plugin's `sales/CONNECTORS.md` says to connect these three in Claude's connector settings.

Helen should open those settings and connect each Google service she uses there. The three cover different categories in the plugin: Gmail for email, Google Calendar for calendar, and Google Drive for docs and knowledge base.